**Custom tool definition: `name`, `description`, `input_schema` (Claude API, Python)**

A custom tool, as written in the Claude Cookbook's vision-with-tools recipe, is a Python dictionary with three keys. `name` identifies the tool, `description` says what it does, and `input_schema` describes its arguments. The schema has `"type": "object"`, a `properties` map giving each field a `type` and a `description`, and a `required` list of field names. This version is shortened to one of the recipe's five fields:

```python
nutrition_tool = {
    "name": "print_nutrition_info",
    "description": "Extracts nutrition information from an image of a nutrition label",
    "input_schema": {
        "type": "object",
        "properties": {
            "calories": {"type": "integer", "description": "The number of calories per serving"},
        },
        "required": ["calories"],
    },
}
```